**Reinstalling the Excel demo agent's Python packages**

*I need a fresh install of the Python packages for the Excel agent in claude-agent-sdk-demos. What do I run?*

Two commands handle it. The Excel agent in `excel-demo/agent` of anthropics/claude-agent-sdk-demos keeps its Python virtual environment in `.venv` and lists its Python dependencies in `requirements.txt`. From the agent folder, activate the environment first, then install from that list with pip:

```bash
source .venv/bin/activate
pip install -r requirements.txt
```